CiteLLM, a connector in the Claude marketplace, says in its listing that every answer to a question put to Claude about a PDF comes with a precise citation. The citation gives the page and the passage from which the answer came, highlighted in an interactive viewer. As sample questions, the listing names figures from a 10-K, a clause in a contract and the key points of a report.